**I billed a request to my test customer, and now it shows up in the token count on my own User profiles page. Did we get charged by mistake?**

Seeing it there is expected. Under Linked billing, a beta feature of Claude Platform OAuth apps, a request that the customer's organization pays for is still counted in **Requests** and **Tokens** on the operator's User profiles page in the Claude Console. The figure that excludes it is **Your spend**. When a request asks to bill the customer, the Claude API either does so or refuses; it never charges you instead. Allow for delay when reading the page: it updates about once an hour, and an individual request can take a few hours to show.